**Q: After the November 2026 update, a friend's Cowork tasks began sending her messages partway through. Mine stayed silent until the end. We're both on third-party deployments of Claude Desktop, so why the difference?**

Two conditions could explain it. Claude Desktop v7.37095.0 (2026-11-24) added messages from Claude in the middle of a Cowork task for third-party (3P) deployments, but only on supported models. In that release, Claude also didn't send these messages where the `otlpContentCapture` setting included `userPrompts`, `assistantResponses` or `toolDetails`. Any one of those three values was enough to prevent them.

A later Claude Desktop release changed the second condition, so that Claude can send messages during a task where `otlpContentCapture` lists those values. On v7.37095.0, check your model and that setting.